`classify_support_request(ticket_contents, actual_intent)` is the evaluation version of the Python ticket classifier in Anthropic's Claude ticket routing example. The added `actual_intent` parameter carries the test case's real intent. After extracting Claude's predicted `intent`, the function compares the two stripped strings and returns four values: the summary, the intent, the comparison result and the token usage.

```python
correct = actual_intent.strip() == intent.strip()
return summary, intent, correct, usage
```